`ant beta:worker` and `ant beta:environments:work` are the commands of the Anthropic CLI (`ant`) for self-hosted environments on Claude Platform. Together they drive and monitor the environment's work queue. The first takes the actions `poll` and `run`, and the second takes `stats` and `stop`:

```sh
ant beta:worker poll
ant beta:worker run
ant beta:environments:work stats
ant beta:environments:work stop
```

Flags are left out above; appending `--help` to any of the four shows the flags it accepts. All of them sit under the `beta:` prefix.